# How Claude Cowork plugins spread across an Enterprise organization

A skill in Claude Cowork often begins as one person's way of working. Some of these skills earn wider use: they have been run through evals, which check the skill against the cases that matter, and they hold up on more than one person's use cases. The efficient way to scale such skills across a whole team is to bundle them into a plugin and then get that plugin to everyone who needs it.

Inside a larger company, the recommended channel for sharing a plugin is the organization's private marketplace. This is a catalog of company-approved plugins, and an admin manages it.

Distribution through the private marketplace works as a hand-off. The person who built the plugin brings it to whoever owns the marketplace for the organization, and that owner publishes it. The role differs from company to company. It might be a team lead, an enablement or operations owner, or IT.

At publishing time, the marketplace owner also decides how the plugin lands for everyone else. There are three options:

| Option | Result for colleagues |
|---|---|
| Available to install | Listed in the company Directory for people who want it |
| Installed by default | Already installed for everyone, and can be turned off |
| Required | Installed, and stays on |

For teammates, the result is simple. The plugin shows up in their Directory with a label showing that it comes from their company, and it sits alongside the public plugins from Anthropic.